Retrieve a Memory Version is an operation in Anthropic's beta API for memory stores. It fetches a single memory version, which is the record of one change to a memory. The request is a GET whose path carries two identifiers, `memory_store_id` for the store and `memory_version_id` for the version:

```
GET /v1/memory_stores/{memory_store_id}/memory_versions/{memory_version_id}
```